**Q: My profile file already has `workspace_id` in it. Isn't repeating it in the Terraform provider block redundant?**

The two settings share a name but do different jobs. In a profile file, `workspace_id` is part of the credential, and it names the workspace to sign in to. The Anthropic Terraform provider's own `workspace_id` and `organization_id` arguments come only from the provider block, so nothing in the profile file fills them in.

The federation environment variables `ANTHROPIC_ORGANIZATION_ID` and `ANTHROPIC_WORKSPACE_ID` work the same way: they belong to the credential, and the provider doesn't read them as its arguments. On the Claude API, write the required `organization_id` in the block, and add `workspace_id` there if you want the workspace pinned.